# Questions and Answers on SOX Testing Evidence

These answers reflect the audit-support skill in Anthropic's finance plugin, which supports SOX 404 testing of internal controls over financial reporting. The skill does not provide audit or legal advice, and qualified financial professionals should review all testing workpapers.

**Does an email count as proof of approval?**
It does when the approver is identifiable and the email is dated. Signed or initialed approval documents also qualify. Undated documents and evidence with no identifiable performer or approver fall short.

**Is a manager's spoken confirmation enough?**
Verbal confirmation is insufficient by itself and must be corroborated. The same holds for a note saying "Per discussion with [name]" that lacks corroborating documentation.

**Which system outputs are acceptable?**
Screenshots showing system-enforced controls are sufficient, as are audit logs that show who performed an action and when. A generic system report without date/time stamps is not.

**Can the tester's own work serve as evidence?**
Yes. Re-performed calculations count when the results match, and observation notes count when they state the date, the location and the observer.

**Where should the evidence be stored?**
The skill suggests organizing files by year and then by control area. In its layout, the Revenue Cycle folder keeps supporting evidence together with the control matrix, the walkthrough documentation (a walkthrough traces a transaction end to end through a process) and one test workpaper for each control.

**What other folders sit under the year?**
The remaining folders are Scoping and Risk Assessment, Procure to Pay, Payroll, Financial Close, Treasury, Fixed Assets, IT General Controls, Entity Level Controls, and Summary and Conclusions. The last of these contains the Deficiency Evaluation and the Management Assessment.